Sizing peak traffic on the Claude API around committed tokens per minute alone leaves out a second constraint. An organization's regular rate limits still apply to its prioritized requests, and a request is declined whenever serving it would go past those limits. This holds for requests assigned to Priority Tier, the legacy service tier reserved for holders of an existing capacity commitment, because each of them draws down the regular rate limits together with the Priority Tier capacity.